Whether a change brought by AI is an opportunity worth leveraging or a problem that needs solving is a judgment that depends on the educator's expertise. Disruptions of both kinds occur, and an educator who knows the field can tell them apart. Frameworks for analyzing these impacts are provided in Claude Academy's course on teaching AI Fluency, in the lesson named "AI's impact and your discipline".